`financial-statements` is a skill in Anthropic's Finance & Accounting plugin that covers income statement, balance sheet and cash flow statement formats, with GAAP (generally accepted accounting principles) presentation and flux analysis methodology. Another skill in the plugin, `variance-analysis`, covers variance decomposition techniques (price/volume and rate/mix), materiality thresholds, narrative generation and waterfall charts.